Session deletion in self-hosted Claude Managed Agents discards any changes to memory stores that the session's sandbox has not yet saved. Those unsaved changes are lost with the session. To avoid this, archive the session first and delete it later, because archiving gives the sandbox time to save what is outstanding.